**What should our logs capture so that we can follow up with Anthropic when a customer's request gets refused?**

Record two identifiers for each request that you attribute to a Claude Platform user profile: the request ID of that call and the `uprof_` ID of the profile it carried. When you ask Anthropic about a refused request, include both of them rather than just one. This is worth doing even for customers whose profiles look clean. A profile with `enforcement_status` set to `unrestricted` shows no open restriction or ban, yet Anthropic can still refuse a request carrying its ID for a reason that the enforcement fields don't display.